**Flashcards: model changes and effort on the Claude API**

Effort is the Claude setting that trades cost for intelligence, with levels such as `low`, `medium` and `high`.

**Front:** Where does model selection fall among cost levers, and why?
**Back:** Last. It limits the intelligence ceiling, so every lever that does not limit it goes earlier.

**Front:** When is it reasonable to test model and effort combinations early?
**Back:** In an eval-driven hillclimb loop (one change at a time, kept or reverted). An eval can detect a stronger model being cheaper at lower effort. Without one, that case is invisible and the swap is the riskiest change.

**Front:** You upgraded to a newer Claude model to save money. Name the three follow-ups.
**Back:** Resolve the new model's breaking changes, run the prompt audit again over prompts, skills and tool descriptions, and re-sweep effort starting at the new model's default.

**Front:** What effort level do you set after dropping one tier?
**Back:** That tier's own default. A hardcoded level is wrong because defaults and supported ranges vary by model.

**Front:** The target tier has no `effort` support. How is it evaluated?
**Back:** At its single default only.

**Front:** Which existing request setting might a cheaper tier reject?
**Back:** The `thinking` configuration. Confirm supported parameters and effort levels before switching.

**Front:** In an advisor design, a cheaper executor consults a frontier model on hard decisions. What must be true for it to pay?
**Back:** The capability gap is wide, and the executor actually consults.

**Front:** What can lower effort do to an advisor pairing?
**Back:** Collapse consultation from most tasks to almost none, leaving the pair scoring under the executor alone.